A site reliability engineer named Tomasz relies on Claude Code's auto mode, in which a permission classifier reviews commands that could otherwise need a permission prompt. After updating, he sees that even a shell command that only reads files is waiting for review, and one such command was blocked. He had assumed harmless-looking commands skipped the check.

This is intended behavior from Claude Code 2.1.281. That release changed auto mode so that, where its classifier review runs server-side, read-only shell commands and sandboxed shell commands also wait for that review. When the review flags one of them, the command is blocked. The condition matters: the change covers setups where the review happens on the server, so Tomasz is seeing it because his sessions use server-side review.